**Three misconceptions about delegating work to cheaper Claude models**

In an orchestrator design on the Claude API, a frontier Claude model acts as coordinator: it plans the job and delegates bulk work to cheaper worker models. The beliefs below do not survive Anthropic's measurements.

**"Cheap workers always lower the bill."** Delegation adds three expenses, namely a plan, a handoff and a merge. A single model gets all three for free. When the job is one dependent chain, such as steps that each need the previous result, or when it fits inside one context window, those expenses buy nothing. Anthropic measured such cases, and each time the coordinator's model running alone at lower effort came out ahead.

**"Where it saves money, quality holds."** The design needs many independent pieces to hand off, ideally more than a context window can contain. On work exceeding any context window, the orchestrator cost about half as much as the frontier model working solo, and its score was lower.

**"A good result on routine tasks will generalize."** On routine search work the orchestrator functioned as tail insurance: average cost was about half, and the reduction was greater at the expensive tail, meaning the costliest tasks. On the harder full set the result reversed.

That reversal matches a general rule for comparing Claude models: judge them on the hardest tenth of the workload. Median tasks hide the differences between models and favor whichever is cheapest, whereas the tasks that a cheap model fails determine total spend. Concentration appears even without failures. Two of the 20 problems in one research run consumed 43% of the spend.